A freelance developer has a client's Zoom chatbot that stopped behaving, and she has one free hour. She wants a short list of basics to rule out before reading logs line by line.

The partner-built Zoom plugin in Anthropic's `anthropics/knowledge-work-plugins` repository has that list: the Rivet SDK 5-Minute Preflight Runbook, at `skills/rivet-sdk/RUNBOOK.md`. It covers server-side Node.js integrations built on `@zoom/rivet`, and it opens with the instruction "Use this before deep debugging." It walks through integration surface, credentials, lifecycle order, event and state handling, upgrade posture, quick probes and a decision tree.

The file describes itself as an operational convention that is recommended, not a required skill file. The entrypoint of the Rivet SDK skill is `SKILL.md`, and the runbook is an optional checklist alongside it.